# How to test a Zoom Marketplace app before submitting it

This procedure follows the Marketplace Publishing & ISV Guide in the partner-built Zoom plugin (Anthropic's knowledge-work-plugins repository). Its checklist has three functional items: the OAuth flow completes successfully, the deauthorization webhook handles cleanup, and error handling is user-friendly.

**Test the OAuth flow in five steps.**

1. Generate the auth URL.
2. Complete OAuth by hand in a browser.
3. Verify that the tokens were stored.
4. Make API calls for a test account. `ZoomAPIClient` is the guide's class that calls the Zoom API on behalf of one account.
5. Check webhook handling by simulating a `meeting.started` event.

```javascript
const authUrl = generateAuthUrl();
console.log('Auth URL:', authUrl);

const client = new ZoomAPIClient(testAccountId);
const users = await client.getUsers();
console.log('Users:', users);

await simulateWebhook('meeting.started', testPayload);
```

**Test deauthorization.** The `app_deauthorized` webhook event arrives when a customer uninstalls the app. Simulate it with a test `account_id`, look the installation up again, and assert that the lookup returns null:

```javascript
await simulateWebhook('app_deauthorized', {
  account_id: testAccountId
});

const installation = await getInstallation(testAccountId);
console.assert(installation === null, 'Installation should be deleted');
```

A null result confirms that the installation record was deleted. The guide says an app must handle `app_deauthorized`, and missing that handling is a common reason for rejection.

**Check two more requirements.** The privacy policy must cover Zoom data usage, and every advertised feature must work. Falling short on either one is also among the common causes of rejection that the guide names.